**Q: I run product at a small company and our backlog is a mess. As I understand it, SuperMe's plugin for Claude has a skill aimed at roadmap prioritization. Have I got that right?**

You have. The skill is called `choose-what-to-build`, and the SuperMe listing in the Claude marketplace says it is for when the user is prioritizing features or a roadmap. A casual question counts. The examples in its description are "what should we build next", "40 feature requests, how do I prioritize" and "customer wants a custom feature, build it". Those range from an open question about direction, to sorting a long list of requests, to deciding about a single customer's request for custom work.